Two questions come up for an investment firm using Claude: whether a process is ready for the next stage, and whether a new model can take over. Both are answered by evals, whose test sets come from the real work of the team concerned. That role for evals is described in "The AI investment firm," a guide published by Anthropic.